**When one request to Claude isn't enough**

Developers building applications with Claude often meet tasks that a single request can't finish, because the job is complex and involves several steps. Two strategies exist for this situation. One lays out the steps beforehand as a fixed series of calls to Claude, and the other supplies a goal plus tools and leaves the route to Claude. The first strategy is called a workflow, and the second is called an agent.